**Decision guide: which MCP effort covers a file-related need?**

Several efforts in the Model Context Protocol (MCP) deal with files. SEPs are MCP's numbered proposals, and Resources is the primitive that addresses content by URI.

| Need | Where to look | Standing |
| - | - | - |
| A client creates or deletes a resource | SEP-2571, Resource Submission for Agent Coordination | Proposes `resources/create` and `resources/delete` |
| A client streams binary content | SEP-2532, Resource Streaming for Binary Content Delivery | Proposes `resources/stream` |
| A separate `files/*` method family | SEP-1708, MCP Client-Brokered Filesystem Access | Closed on 23 January 2026 |
| Reading skill files | The Skills extension from the Skills Over MCP Working Group | Published |

For create, delete or streaming, follow the Filesystems Working Group. It is chartered to reconcile the proposals that extend Resources into one coherent design, so treat the method names above as proposed.

For `files/*`, expect no revival from that group. A parallel primitive beside Resources is outside its scope, and it broadens Resources instead.

For skills, there is no need to wait on write support. The Skills extension uses Resources for file reads, defines optional directory reading, and does not depend on filesystem write operations.

For the general goal of one efficient client interface that discovers, retrieves and modifies filesystem-shaped resources across sources, the Filesystems Working Group is the owner. It exists to align Resources with general filesystem semantics, and it will determine which semantics fit MCP and produce one or more Extensions Track SEPs that apply them consistently.